**What the Cognee Memory plugin includes**

The Cognee Memory plugin for Claude Code comes with seven named components: `cognee-code`, `cognee-digest`, `cognee-forget`, `cognee-remember`, `cognee-search`, `cognee-standup` and `cognee-recall`. Between them they index and query code repositories, summarize past coding-agent sessions, store data permanently in the Cognee knowledge graph, delete stored data, and search memory for relevant context.